**Why an MCP client may meet different scope limits in an enterprise**

A Model Context Protocol (MCP) client cannot assume that the scopes it sees under standard, user-driven authorization will match what it gets when a company's identity provider issues the tokens. The restrictions on such tokens may be different, so scope errors can occur and the client has to deal with them gracefully. Enterprise-Managed Authorization, the MCP extension for centrally controlled access, makes this an obligation for clients: respect token scopes.